**Claude called `web_fetch` alongside my own tool and the fetch result was missing. I've now sent my `tool_result`. Where will the fetched page turn up?**

At the start of the next response. In a turn that mixes a server tool (run by Anthropic) with a client tool (run by your code), the Claude API attaches your results to the assistant turn, which is still open. It then runs the deferred server tool and lets Claude carry on.

For a server tool that Claude called directly, the next response opens with the result block, here `web_fetch_tool_result`. Its `tool_use_id` matches the `id` of the `server_tool_use` block in the previous response, and that block isn't repeated. Newly generated content follows, along with a fresh `stop_reason`.